**Porting permission config from Python to Go, C#, Java or PHP**

*Translating a Python agent definition to Go, and a colleague is doing C#. Are the permission fields spelled identically in those two?*

Nearly. In the SDKs for Claude Managed Agents (beta), Go and C# differ only on the MCP fields, where Go capitalizes all of `MCP`:

| Python | Java, PHP | C# | Go |
| --- | --- | --- | --- |
| `default_config.permission_policy` | `defaultConfig.permissionPolicy` | `DefaultConfig.PermissionPolicy` | `DefaultConfig.PermissionPolicy` |
| `mcp_server_name` | `mcpServerName` | `McpServerName` | `MCPServerName` |
| `mcp_servers` | `mcpServers` | `McpServers` | `MCPServers` |

The `tools` and `name` fields become `Tools` and `Name` in both C# and Go. So your Go code uses `MCPServerName` and `MCPServers`, while your colleague's C# code uses `McpServerName` and `McpServers`.